**Created a replacement user profile for an EFS customer. Can I save effort by keeping their Bedrock project?**

You can't keep it. With Enterprise Frontier Safeguards (EFS) on Amazon Bedrock, each end customer's project is linked to a user profile that identifies them to Anthropic, and a linked project can't move to another profile. Repeat the whole onboarding for that end customer with a new profile and a new project: link the two, save the bucket and key on the new project, and turn on EFS for it.

Treat this as an exception. An end customer's profile shouldn't change, and if you do need to change it, don't do so more than once in any 30-day period.